**We have admins in several Claude organizations. Whose job is it to accept the Platform Zero Data Retention terms, and where are they?**

The acceptance comes from an admin of the organization that creates your user profiles, so find that organization first. That admin opens the Verification Portal and accepts the terms under **Programs**. How they reach the portal depends on where the organization is: the Claude API, Claude Platform on AWS, or Claude Models on Google Cloud (Anthropic managed). If you offer zero data retention (ZDR) from more than one organization, accept in each unless they're linked, and separate eligible traffic in all of them beforehand. Accepting too early can give ZDR to customers who aren't eligible.